Objects that admit extra, undeclared keys cannot be described in a schema for structured outputs on the Claude API. Each object has to be closed, whether it sits at the top of the schema or is nested inside another one. The JSON Schema keyword that closes it is `additionalProperties`, and `false` is the only value that the feature supports for it.